**Channel only** is one of three values of **How should Claude work in channels with guests**, a Claude Tag setting that controls what Claude does in Slack channels that include a guest. It keeps Claude answering in a channel shared with contractors, clients, or agency partners, while the rest of the organization's setup stays out of that conversation. The value takes effect only where the **New** Claude Tag version answers. If the scope is still set to **Legacy (disabled)**, a channel with a guest in it is handled as if **Restrict** were chosen, and Claude doesn't reply there.